**List User Activity (Claude Analytics API)**

List User Activity is an endpoint of the Claude API's organization Analytics group. It reports activity for each user in the organization on a given day, and its results use cursor-based pagination. The request uses the GET method on this path:

```http
GET /v1/organizations/analytics/users
```

The scope is a single day, which sets it apart from Get Activity Summaries, where the scope is a date range.